If a colleague attests to a security control in claude.ai and types a reply to the question that the page asks, Anthropic saves that reply with the attestation. The saved reply is called the comment. Everything structured about the attestation, such as which control it concerns and who made it, belongs to the other stored part, the fields. Fields and comment together form the control's latest Security posture attestation, which is the record that Anthropic stores of how the organization stands on that control.